`AccountRootAdmin` opens the AWS KMS key policy used for Claude customer-managed encryption keys (CMEK). It allows every KMS action to the root principal of the customer's own AWS account:

```json
{
  "Sid": "AccountRootAdmin",
  "Effect": "Allow",
  "Principal": {
    "AWS": "arn:aws:iam::<AWS_ACCOUNT_ID>:root"
  },
  "Action": "kms:*",
  "Resource": "*"
}
```

Because this gives the account full admin control, no key administrators are selected at the **Define key administrative permissions** step of the AWS KMS Create key wizard.